The ad-manager skill in Anthropic's Small Business plugin has a diagnostics reference that interprets two patterns involving CTR, the click-through rate. Frequency (times the average person saw the ad) climbing while CTR falls signals creative fatigue, and the fix is new creative, not more money. Strong CTR with weak conversion means the ad is doing its job while the landing page or the offer is not. For that case the reference says, "Do not touch the ad."